`.addMessage(response)` appends an entire `BetaMessage` from Claude to the next request in the Anthropic Java SDK's beta tool-use flow. The reply goes back unchanged, and any thinking blocks it contains go with it. In a tool-use conversation the call comes just before the user message that carries the tool results. Here `createParamsBuilder` is the beta `MessageCreateParams.Builder` and `toolResults` is a `List<BetaContentBlockParam>`:

```java
createParamsBuilder
    .addMessage(response)
    .addUserMessageOfContentBlockParams(toolResults);
```